**Glossary of configuration names in Claude Code 2.1.284**

These identifiers were added or changed in version 2.1.284 of Claude Code, Anthropic's agentic coding tool. They are grouped by where they are configured.

**In `keybindings.json`**

`effortSlider:decreaseEffort`, `increaseEffort` and `toggleUltracode` are keybinding actions for the `/effort` slider. Because they exist, the slider's arrow keys and its Tab key can be rebound.

**On the Claude apps gateway**

`auth: { google: {} }` is an option for a `telemetry.forward_to` destination. It draws on the gateway's Google Cloud credentials so that telemetry can go directly to Google Cloud's OTLP endpoint.

`private_key_jwt` names certificate client authentication between the gateway and its identity provider. It serves identity providers that issue certificate credentials in place of client secrets.

These two gateway options face different parties: the first authenticates telemetry export, and the second authenticates the gateway to its identity provider.

**In VS Code settings**

"Claude Code: Show Message Timestamps" is an optional setting that is off by default. Once on, it places a time above every prompt and response, and it inserts a date line at the point where the day changes.

`CLAUDE_CONFIG_DIR`, when placed in the `claudeCode.environmentVariables` setting, takes effect only if its value is an absolute path. The release also began passing it to terminals that continue the chat.